To learn the exit code and standard error output of a failed Claude Code process, a Python Agent SDK (`claude-agent-sdk`) program reads `exit_code` and `stderr` from the exception that was raised. The first is an integer or `None`, and the second is a string or `None`. That exception is `ProcessError`, which derives from the SDK's base error class, `ClaudeSDKError`.

```python
async def main():
    try:
        async for message in query(prompt="Run the test suite"):
            print(message)
    except ProcessError as e:
        print("exit code:", e.exit_code)
        print("stderr:", e.stderr)
```